**Signs that an offering needs careful classification**

Suppose a company passes Enterprise Frontier Safeguards (EFS) on to its own customers, or zero data retention (ZDR) on the certain models where this rule applies. Some of those end customers may not be eligible. The product may call Claude for both a recap and a chat, or an upcoming release may alter what people type in or view. These are the cases where it matters most whether each offering is promptable (open-ended instructions and output) or non-promptable (either side reliably limited), the classification that Claude Platform uses.